At an online tutoring company, dozens of Zoom sessions end on the hour. The platform engineer would rather line the recording transfers up as background jobs than run each one inside the request that announces it.

For this, the Recording Download Pipeline guide in the partner-built Zoom plugin (anthropics/knowledge-work-plugins repository) uses a Redis-backed queue from the Node.js package `bull`. The queue is named `recording-uploads`. Its Redis address comes from the `REDIS_URL` environment variable, with a placeholder address as the fallback. The queue's `process` handler reads `file`, `meetingUuid` and `topic` from `job.data` and calls `downloadWithRetry`, the guide's function that downloads a recording file from Zoom and uploads it to S3 with retries.

```javascript
const Queue = require('bull');
const recordingQueue = new Queue('recording-uploads', process.env.REDIS_URL || 'redis://YOUR_REDIS_HOST:6379');

recordingQueue.process(async (job) => {
  const { file, meetingUuid, topic } = job.data;
  return await downloadWithRetry(file, meetingUuid, topic);
});
```